**My manager wants a review of the plugins in our Claude Enterprise organization. I only hold a Compliance Access Key. Which API do I call, and whose rate limits apply?**

Call the Admin API's Plugins API, because plugins and plugin marketplaces aren't part of the Compliance API. Your key still works for reads if it has `read:compliance_org_data` and the Compliance API is on. With it you can:

- list plugins and retrieve one
- list a plugin's versions, retrieve a version and download a version's files
- list a plugin's installation settings and its shares
- list plugin marketplaces and retrieve one

These calls count against the Admin API's rate limits. The Compliance API's limits don't apply to them, even though the credential is a Compliance Access Key.